`repository` and `digest` are the two Helm values that pin an image you built for a forward proxy in a Claude Enterprise MCP tunnel. In `values.yaml`, set them under `gateway.image` for `tunnel-gateway` and under `tunnel.client.image` for `tunnel-client`, reusing the existing `gateway` and `tunnel` keys. Docker Compose combines the two values as `<repository>@<digest>` in `.env`, where `PROXY_IMAGE` selects `tunnel-gateway` and `TUNNEL_CLIENT_IMAGE` selects `tunnel-client`.